**Scaling up: many documents, or many passes over one**

High-volume PDF work with Claude tends to take two forms. An archive of separate reports needs a way to handle a large number of documents, which batch processing provides through the Message Batches API (`client.messages.batches.create` in the Python SDK). A single reference document that is queried again and again benefits from prompt caching, enabled by putting `"cache_control": {"type": "ephemeral"}` on its `document` content block.